Some long sessions get no further turns after self-hosted Claude Managed Agents is rolled back to 0.16.x or earlier: the next turn ends them, and the end is permanent. The way to protect the work is to finish needed tasks in them before the rollback, on the newer release. Two things identify the affected sessions. Their history exceeds 200,000 tokens, and their model is Claude Haiku 4.5.